**Q: Beginner with tracing. I hear Claude supports OpenTelemetry. Is that something I turn on in code or in the Console?**

Both exist, and they are separate sources of spans, the records a trace is made of. OpenTelemetry export launched in beta on October 14, 2026 for tracing Messages API requests and Claude Managed Agents sessions in your observability platform.

On the code side, the Claude SDK emits spans in Python, TypeScript, C#, Go, Java, PHP, and Ruby. On the API side, you get spans after you add an OpenTelemetry destination in the Claude Console. Seeing SDK spans doesn't replace that step: spans from the API require the destination.